After a call in which the customer agreed to a larger order and a colleague took over the account, a sales operations analyst has three record changes to make and would rather not switch applications. The Claap plugin for Claude can act as well as read. Through it, Claude can move a deal's stage, amount or owner, update contacts, and create AI fields and views; AI fields are the structured labels Claap applies to customer signals. These changes are written straight through to the user's connected HubSpot. The analyst can ask Claude to raise the deal amount, reassign the owner and advance the stage, and the updates land in HubSpot, provided HubSpot is connected.